A veterinary clinic chain runs an onboarding script that turns Claude on in each new clinic's Slack channel. One run fails, yet the developer finds that the channel was registered anyway, and she wonders whether the failure message was wrong.

It wasn't. In the Claude Tag API (beta, for Claude Enterprise organizations only), a Set Up Slack Channel request has two steps: the channel is set up first, and its settings are applied second. A channel setup error tells her that the first step went through and the second did not. The response gives her two values to read: `error.details.error_code` names the cause, and `error.details.slack_channel_id` holds the ID of the new channel. Her script should save both values rather than assume that nothing happened. One caution applies: after the `409` code `slack_channel_set_up_settings_conflict`, the returned ID can't be relied on.